The Primary Owner of a Claude organization is the person who applies the HIPAA configuration, an organization setting on Claude Enterprise plans. Preparing devices is a separate job that belongs to the IT or security administrator who manages the macOS and Windows computers where members run Cowork in Claude Desktop. Anthropic recommends an order for the two jobs: the administrator finishes the computer preparation first, and the Primary Owner applies the configuration afterward.